**Q: Here's my plan: run Haiku for everything and let it consult Opus when it gets stuck. That should beat just running Sonnet, shouldn't it?**

It didn't in the Claude Cookbook's cost-optimization eval for the Claude API (August 9, 2026). That guide paired a cheaper driver model, either Haiku or low-effort Sonnet, with an Opus advisor tool the driver could consult. The advisor recovered some of the driver's misses, but the configurations scored 7–9 out of 10 at about $0.050–$0.127 per task. Cached medium-effort Sonnet scored 10/10 at about $0.050. The weakness is the decision to consult: without a cheap signal to gate it on, the driver has to recognize the hard cases itself.